Rogo, the finance research platform powered by Claude, develops financial models as one of the capabilities in its Claude Marketplace listing. Seven kinds are named there: DCFs (discounted cash flow models), LBOs (leveraged buyout models), merger models, operating models, trading comps, transaction comps and forecasts. "Comps" is short for comparables.